**Q: I'm new to MCP, and honestly I don't see the point of describing a tool's output. The tool returns what it returns, doesn't it? And why put a description on each field?**

The output schema exists for the client's benefit: it tells a Model Context Protocol (MCP) client what shape of data to expect from the tool. The `description` strings add meaning on top of that shape, each one explaining a field to whoever reads the schema. Take two fields from the `output_schema` of a weather alerts tool built with the Ruby MCP SDK:

```ruby
severity: { type: "string", description: "How severe the event is" },
instructions: { type: "string", description: "What people in the area should do" }
```

The type says both are strings, while the descriptions say what they contain. The tool's structured content, JSON that applications can use directly, matches this schema.